**Before a design review I'd like to read up on how inclusion and consistency proofs get computed for the Access Transparency log. Is that covered in RFC 8785?**

That is the wrong RFC for proofs. RFC 8785 is the JSON Canonicalization Scheme used for leaves. The document you want is RFC 9162 (https://www.rfc-editor.org/rfc/rfc9162), which supplies three algorithms for the Access Transparency transparency log (beta): the Merkle tree, the inclusion proof, and the consistency proof.

An inclusion proof shows that an event is committed in the log by reproducing the signed root hash. A consistency proof shows that the current log still extends a checkpoint, the signed statement over all entries so far, that you kept earlier.